**Q: I assumed you always have to wait for a full sentence from Claude before handing text to a speech engine. Is there any way around that with ElevenLabs?**

There is: sentence buffering isn't required with the ElevenLabs WebSocket API. It accepts streaming text input, so a Claude voice assistant can pass text chunks directly to the text-to-speech (TTS) engine as they arrive from Claude's stream, without detecting sentence boundaries first.

The same change solves the quality problem of sentence-by-sentence synthesis. When each sentence is sent in a separate TTS call, the engine treats it as a standalone utterance and the audio sounds disconnected. The Claude Cookbook notebook "Low latency voice assistant with ElevenLabs" names the WebSocket API as the solution, and its companion Python script `stream_voice_assistant_websocket.py` uses WebSocket-based TTS.